**Q: Before I clone Claude for Financial Services, I assume I'll need to compile or bundle the plugins somehow after editing them. What's the build process?**

There isn't one. Everything in the anthropics/financial-services repository is file-based, written in markdown and JSON, with no build step. The README puts it in one line: "Everything is file-based — markdown and JSON, no build step."

In practice, changing the behavior of Claude for Financial Services means editing files. An agent's scope is adjusted in the markdown file `agents/<slug>.md`. The data connectors are configured in a JSON file, `plugins/vertical-plugins/financial-analysis/.mcp.json`. Firm terminology, processes and formatting standards go into skill files. None of these has to pass through a compiler or bundler.